A history teacher edited his settings file carefully, saved it, went back to the open chat and asked Claude to look at his lesson plans. Nothing had changed, and no file tools were in sight.

He had added the Filesystem Server, a local Model Context Protocol (MCP) server, to `claude_desktop_config.json`, but saving is not the last step. Claude Desktop has to be completely quit and then restarted, since the restart is what loads the new configuration and starts the MCP server.

Once the app is running again, he can look for "filesystem" in the connector list under "Manage connectors". If it still doesn't show up, the next checks are the file's syntax, whether the listed paths are valid and absolute, and the logs, which show why the server is not connecting.